**Q: When I ask Claude about a PDF through the API, do the file and my question go in two separate messages?**

They can share one. The Claude Cookbook's PDF notebook, written in Python for the Claude API, sends a single message with `"role": "user"`. Its `content` is a list of two blocks: the document block carrying the base64-encoded PDF comes first, and a text block with the question follows.

```python
messages = [
    {
        "role": "user",
        "content": [
            {"type": "document", "source": {"type": "base64", "media_type": "application/pdf", "data": base64_string}},
            {"type": "text", "text": prompt}
        ]
    }
]
```

Here `base64_string` is the encoded PDF and `prompt` is a string with your instructions.